Seeing what a student would see is the purpose of an optional test run for law clinic supervisors. It happens after the practice-area guide has been written, and only if the supervisor accepts the offer. Claude is then instructed to act out the drafting skill, `/legal-clinic:draft`, reading the fresh guide and handling a sample client letter through one complete cycle under the pedagogy posture the supervisor configured, the setting for how much the skill does versus the student. The skill that makes this offer is `/legal-clinic:build-guide`, from the legal-clinic plugin in Anthropic's claude-for-legal repository.